Server Side Request Forgery (SSRF) is a risk that Model Context Protocol (MCP) proposal SEP-991 (created 2025-07-07) identifies for Client ID Metadata Documents. The authorization server takes a URL from an unknown client as the client_id and fetches it. A malicious client could use this to send non-metadata requests on the server's behalf, for example to a private administration endpoint the authorization server can access. Validating the URLs, and the IPs they resolve to, before initiating the fetch can prevent it. SEP-991 is Final and kept as a historical record.